**Q: Gateway key lives in a vault. I use Zsh. Steps to have Claude Code fetch it?**

Configure an `apiKeyHelper`, the command Claude Code runs to retrieve your LLM gateway credential. These steps work for Bash and Zsh.

First, write a script that prints only the credential, for example at `~/bin/get-gateway-key.sh`:

```bash
#!/bin/bash
vault kv get -field=api_key secret/llm-gateway/claude-code
```

Second, make the file executable. Third, point to its path in `~/.claude/settings.json`:

```json
{
  "apiKeyHelper": "~/bin/get-gateway-key.sh"
}
```

The vault command is an example, so substitute whatever retrieves your own key. Keep the output clean: on Claude Code v2.1.227 or later, a banner or log line next to the key causes the helper to fail.